`/output-style [name]` is a slash command introduced in Claude Code 2.1.269. It does two jobs: it lists the output styles and it switches between them. The command is not limited to a local terminal. It also works over Remote Control, in cloud sessions and in other headless sessions.

```
/output-style [name]
```